**Total beginner here! I want to build my own video app in the browser with Zoom's Video SDK, and I have no idea what to tackle first. Is there a sensible order?**

Yes. The video-sdk/web skill in the partner-built Zoom plugin (anthropics/knowledge-work-plugins) recommends five steps for newcomers to the Zoom Video SDK for Web:

1. Read the architecture pattern: Create Client → Init → Join → Get Stream → Use.
2. Implement session join, using the complete JWT and join code. The JWT is a signature generated on the server.
3. Listen to events, which the skill marks as critical because the SDK is event-driven.
4. Implement video with `attachVideo()`, not `renderVideo()`.
5. Troubleshoot any issues with the quick diagnostic checklist and error code tables.